Review of a change to a live Linked billing app, in the Claude Platform OAuth beta, happens after the change is already visible. The edit takes effect the moment the Claude Console saves it, which means customers see it before Anthropic finishes reviewing. Meanwhile the app's status reads **In review**. This covers the edits that start a review: name, logo, homepage, and redirect URIs. With invoiced billing, where Anthropic invoices your organization for API usage, no change starts a review.